Before writing help-center articles, the support lead at a tide-and-surf forecast service lists the ways customers reach its connector: by entering the server by hand, on a phone, or inside a bundle. Which of these offer account creation through Claude?

For sign-up from your connector (signing in with Claude is in beta), the **Continue with Claude** dialog box doesn't appear at the moment of adding in any of the three:

- The person adds the server as a custom connector.
- The person uses Claude for iOS or Claude for Android.
- The person adds a plugin, meaning a bundle of connectors and tools, that includes this connector along with others.

The plugin route has a caveat that belongs in the article: the dialog box can still appear later, during the plugin's setup.